A support bot opens its system prompt with the customer's current place in the queue, and the number moves on every call. The result on the Claude API is that the conversation behind it is written to the cache again each time instead of being read. Nothing after the changing number can match, because comparison proceeds byte for byte through tools, then system prompt, then messages, and stops helping at the first difference. This behavior is the byte-exact prefix match of the Claude prompt cache.